"Widget Does Not Load" is one of the common web issues listed in the Contact Center troubleshooting guide of the Zoom plugin, which is partner-built and kept in Anthropic's knowledge-work-plugins repository. The guide puts the cause on a Content Security Policy (CSP) or a domain allow-list that blocks script or network access. To get the Zoom Contact Center web widget loading, it says to update the CSP headers and the Marketplace domain allow list entries.